Token counting's zero data retention (ZDR) status on Claude Platform is "Eligible", with a qualification: restrictions apply to Covered Models. The status concerns the `/v1/messages/count_tokens` endpoint, which counts the tokens in a message before a request is sent to Claude. Anyone relying on ZDR for this endpoint should check whether the model being passed is a Covered Model and which restrictions apply to it.